**404 from `POST /v1/organizations/ip_allowlist`. Path is correct. Why?**

**Answer:** The Claude API's Replace IP Allowlist endpoint returns `404` in two situations that have nothing to do with a typo in the URL. The first is a missing beta header. The IP Allowlist API is in beta, and every request has to carry this line:

```
anthropic-beta: admin-ip-allowlist-2026-10-22
```

The second is an organization that isn't enabled for this beta, which gets `404` even with the header present. Check the header first, since it is the part you control in the request. The API is available to Claude Enterprise and Claude Console organizations, and not to organizations managed through a cloud provider.